An engineer writing instructions for an overdue-invoice workflow was about to paste in several blocks of CSS so the output would look right. A reviewer asked whether that styling belonged there at all.

In Anthropic's small-business plugin it does not. Each skill has a SKILL.md file, and the shared `artifact-style.md` says the house style must not make those files grow. A skill's delivery step is one line, with the specific components named:

"Render the result using the house artifact style (`../../shared/artifact-style.md`),"

For an invoice list, the named components might be the header, the table, the status pill and the footer, all of which the shared file defines. The engineer deletes the pasted CSS, because the rule is that all the CSS and component detail stays in that one shared file.